A wholesale bakery's new developer inherited the link between Claude and the order system, and its signing authority is getting old. She doesn't know which set of replacement steps applies.

On a Claude Enterprise MCP tunnel, the answer depends on what was supplied at deployment. The "Replace your own CA" procedure is only for installs that were given a certificate authority (CA) along with its key. Helm values show this with `caSecret`, and a Docker Compose `setup` service shows it with `--ca-dir`.

The restriction exists because these steps put the CA key inside the deployment. On Kubernetes, whoever can read the namespace's Secrets can read that key. On Docker Compose, the same is true of whoever can read `data/`. So the replacement must be a CA created for this one tunnel. The bakery's company CA stays out of the deployment.